**Did my app mix up two users' sessions?**

*The Claude API rejected a Claude Sonnet 5.5 request with a 400 saying a thinking block is "bound to a different conversation". I assume my session routing crossed two users, but the logs look clean.*

Your routing isn't what the error is about. It comes from the preserved-thinking prefix check, which looks at the content ahead of a thinking block and makes no comparison of sessions or users. In that message, "a different conversation" means that the content before the block differs from what was there when Claude produced it.

So the same user in the same session can trigger the error if your code altered something earlier in the request. Search for that alteration in the content that precedes the rejected block.